**Zoom webhooks: at-least-once delivery**

Zoom webhooks use at-least-once delivery, according to `common-issues.md`, the REST API troubleshooting guide in the Zoom plugin of Anthropic's knowledge-work-plugins GitHub repository. At-least-once delivery means the same notification can arrive more than one time. The guide therefore tells developers to "design idempotent handlers." A handler is idempotent when processing the same delivery twice leaves the same result as processing it once.